# Troubleshooting: Activate External Storage (Claude API, beta)

Activate External Storage is the Claude API beta method `POST /v1/organizations/external_storage/{external_storage_id}/activate`. It verifies pending External Storage, a bucket in the organization's own cloud account, and makes it available.

**The call failed, and the HTTP status alone doesn't say why.**
Open the response body and read `error.details.error_code`. The codes particular to this method are reported there. The method can also return the Claude API's general HTTP errors, as any method can, so a failure is not always one of the codes listed below.

**The status is 400.**
Six method-specific codes share this status, so the code value is what tells them apart:

- `grant_required`
- `invalid_storage_arn`
- `organization_not_eligible`
- `provider_not_allowed`
- `storage_verification_failed`
- `user_profile_not_found`

**The status is 403.**
The method-specific code paired with 403 is `sandbox_egress_restricted`.

**The status is 503.**
Look for `authorization_check_unavailable`, the only method-specific code that comes with 503.

**The call succeeded, yet nothing about the storage changed.**
This is the expected result when the storage was not pending. For storage that is already available, active or draining, Activate External Storage performs no check at all and returns the storage exactly as it was. Calling the method again on such storage is therefore not a way to re-test the bucket, and a successful response in that case does not mean that a fresh verification took place.